The `page` query parameter of List Compliance Groups (`GET /v1/compliance/groups` in the Claude API) retrieves the next page of results. It is an optional string that takes the pagination token found in a previous response's `next_page` field. The token is opaque: clients should pass it along as received and not attempt to parse or interpret it, because its format may change without notice.

```bash
curl "https://api.anthropic.com/v1/compliance/groups?page=$NEXT_PAGE" \
    -H 'anthropic-version: 2026-10-21' \
    -H "Authorization: Bearer $ANTHROPIC_COMPLIANCE_API_KEY"
```

Here `$NEXT_PAGE` is a shell variable holding the earlier `next_page` value.